Resemblance to a known failure does not prove that the cause is the same. Imagine Claude Fable 5 spotting a signal that looks familiar and preparing to restart something in response. A prompt can require it to confirm first that the evidence supports that restart specifically, and likewise for a delete or a config edit. The requirement is a boundary on commands that change system state.